**Why an MCP App can't offer a download by link**

Pointing Claude at a file and expecting it to be fetched doesn't work for MCP App downloads: Claude retrieves nothing on behalf of the view (one rendered instance of the app's UI). The actual data has to be in the request, in the `text` or `blob` field. If a request holds nothing but links, Claude refuses it, and adding links alongside real files also risks a refusal. For that reason, the `contents` passed to `app.downloadFile` should leave out every `resource_link` item.